A contracts manager has spotted uncapped liability in a master services agreement and wonders aloud, "Does this need GC sign-off?" GC means general counsel.

That question is one of the requests the escalation-flagger skill in Anthropic's commercial-legal plugin (repository anthropics/claude-for-legal) is written for, along with "who needs to approve this", "escalate this" and "route this for approval". It also applies when another skill finds an issue beyond the reviewer's authority. The command is `/commercial-legal:escalation-flagger`, and its argument either describes the issue or references a review memo. Describing it directly looks like this:

```
/commercial-legal:escalation-flagger
The Acme MSA has uncapped liability — who approves and what do I say?
```

With a memo already written, he can reference it instead:

```
/commercial-legal:escalation-flagger
Reference: acme-review-memo.md
Issue: §8.2 indemnity carveouts
```